Two questions come up while a parking-garage software team writes its incident runbook. If the system halts a misbehaving billing agent, will it start again by itself the next day? And if an agent looks bad after a single serious flag, can a person stop it right then?

The team uses risk detection on a self-hosted Claude Managed Agents server, which has Claude review sessions for risky behavior. With automatic pause turned on, the server pauses an agent when a check finds three or more high-risk sessions in 24 hours. That agent stays paused until an administrator resumes it, so the runbook needs a step naming the administrator who does so. For the second case, you can pause a flagged agent yourself without waiting for the automatic threshold. The runbook should also warn that a pause stops the agent's running sessions.